For a cache read to succeed after a big jump in conversation length, an entry must already exist within reach, because the Claude Messages API searches only for writes made by earlier requests and checks just 20 positions per breakpoint. A breakpoint pushed 20 or more blocks past the last write misses it. Developers who expect such jumps prepare early, letting a write build up near that position ahead of time. In Claude prompt caching this is done with a second `cache_control` breakpoint, set from the start.